**Model support for `async_tools` across a session's agents**

The `async_tools` setting, which lets agents in Claude Managed Agents (beta) work while their tool calls are open, reaches the primary thread, subagents and the threads of workflow runs. Model support is required just as widely. The main agent's model must support async tools, and so must the model on each predefined agent that it lists for subagents or workflows. Two further requirements apply: an agent environment, and the latest version of the SDK or the CLI.